All 4,000 employees at one company were given access to Cowork, and Claude Code runs across that whole company. Its co-founder and CTO aims to deliver customer value faster by raising AI fluency company-wide, and he said he only returned to shipping production code once he was using Claude Code. The company is DoorDash, and the executive is Andy Fang, a guest on Office Hours with Boris Cherny on claude.com.